Data Entry Assistant is a Claude-powered AI assistant from Benchling, the biotech R&D platform. It takes unstructured data from study reports or instrument files and turns it into structured, searchable records. According to Anthropic's Benchling case study, this saves hours per study and reduces transcription errors. The case study also reported that the assistant saves scientists up to 2 weeks spent transforming complex data.